**Questions to ask before believing a pass**

Did the session contain any thinking blocks? Does your code keep them, or strip all thinking? Is the model one with preserved thinking, such as `claude-opus-5-5`? If you omitted the Claude API beta header `thinking-binding-controls-2026-08-01`, could the model have let failing blocks through with no error? A wrong answer to any of these means the test proved nothing about whether your code alters content before thinking blocks. Even with right answers, you have validated only the checked blocks in those sessions. The pass itself is defined as no error and no `prefix_binding_mismatch` entry.